# How to recover a Claude Code script or Agent SDK program from a revoked OAuth token

**1. Recognize the error.** In an interactive Claude Code session, an invalid saved login appears as `OAuth token revoked · Please run /login` or `Please run /login · API Error: 401 OAuth access token has expired ...`, and typing `/login` at the prompt signs in again. An expired or revoked long-lived token in `CLAUDE_CODE_OAUTH_TOKEN` triggers the same messages.

Non-interactive mode (`-p`) and the Agent SDK use other wording, with the structured error code `authentication_failed`:

```text
Failed to authenticate. API Error: 401 OAuth access token has expired ...
Failed to authenticate: OAuth token revoked. Please log in again or contact your administrator.
Failed to authenticate: OAuth token revoked. Set CLAUDE_CODE_OAUTH_TOKEN to a new token from `claude setup-token`, or unset it and run `claude auth login`.
```

**2. Allow for older wording.** Before Claude Code v2.1.287, `-p` runs and Agent SDK programs reported a revoked token as `Your account does not have access to Claude. Please login again or contact your administrator.`

**3. Sign in where the program runs.** If the command or program uses a saved login, start an interactive session in the same environment:

```bash
claude
```

Complete `/login` there, then run the `-p` command or the Agent SDK program again.

**4. Change the credential for unattended jobs.** Automation that can't sign in interactively has two options. It can authenticate with `ANTHROPIC_API_KEY`, or it can use a long-lived token generated by this command and supplied through `CLAUDE_CODE_OAUTH_TOKEN`:

```bash
claude setup-token
```

A long-lived token can still expire or be revoked. In that case, generate a fresh one and restart with it.